A consultant is building the same spending dashboard for two customers. One is a software company that manages its organization in the Claude Console; the other is a retailer whose staff use Claude Enterprise on claude.ai. The consultant needs to tell each customer what credential to supply.

Claude Platform's Usage and Cost Analytics API (beta; `GET /v1/organizations/analytics/usage` and `GET /v1/organizations/analytics/cost`) serves both kinds of organization, with different credentials.

The Console organization uses either an Admin API key (`sk-ant-admin...`) or an `org:admin` OAuth token. The default SDK client and the `ant` CLI read the key from `ANTHROPIC_API_KEY` and the token from `ANTHROPIC_AUTH_TOKEN`.

The Claude Enterprise organization uses a `read:analytics` key, a scoped key that its primary owner creates in claude.ai. The dashboard's setup form should ask for the organization type first and then request the matching credential.